**How to collect the meeting values for a Zoom Meeting SDK app in Unreal**

According to the Unreal Meeting SDK environment variables reference in the partner-built Zoom plugin for Claude (GitHub repository anthropics/knowledge-work-plugins), an Unreal integration of the Zoom Meeting SDK works with these six variables:

```
ZOOM_SDK_KEY
ZOOM_SDK_SECRET
ZOOM_MEETING_NUMBER
ZOOM_MEETING_PASSWORD
ZOOM_ROLE
ZOOM_ZAK
```

The steps below gather the three that concern the meeting itself and a host start.

1. **Get the meeting number.** `ZOOM_MEETING_NUMBER` identifies the meeting, and the app needs it to join or to start one. Three places provide it: the Zoom invite, the web portal and the Meetings API.
2. **Add the passcode where it applies.** `ZOOM_MEETING_PASSWORD` holds the meeting passcode. The reference lists it as conditionally required rather than always required. Look for it in the Zoom invite details or obtain it from the Meetings API.
3. **Obtain a host token for a host start.** When the app will start the meeting as host, it needs `ZOOM_ZAK`, the host authorization token. That token comes from the Zoom REST API token flow, not from the invite.

The invite and the Meetings API can each supply both the number and the passcode, while the web portal is named only for the number. The remaining three variables, `ZOOM_SDK_KEY`, `ZOOM_SDK_SECRET` and `ZOOM_ROLE`, are the ones marked as required without a condition.